When a member's access to the projects they own is restored, the event is listed in the Claude Compliance API's activity feed, `GET /v1/compliance/activities`. The record carries an `actor`, and it identifies the affected member through a tagged ID in `user_id` only when that member is known; code reading the feed should handle a missing or null `user_id`. This activity is the `OwnedProjectsAccessRestored` object, and its `type` value is `owned_projects_access_restored`.